**Which attachment types skip the label check?**

Images, text files, archives, attached emails, and cloud links have no label check of their own. That applies to sensitivity label blocking in Claude for Excel, PowerPoint, Word, and Outlook, the setting that keeps Claude from working with content under Microsoft Purview labels that an organization chooses to block. It is available on Enterprise plans and applies when you sign in with an account in your Claude organization. The attachments that do get checked are PDF files and Office files in current formats. A screenshot, an archive, or an email attached to another email is not examined for a blocked label in its own right.